**We deployed a new MCP tool and running chats started failing**

*Our MCP server gained one tool this morning. Since then, some open Claude Opus 5.6 conversations return a 400. Related?*

It can be. The API checks that nothing before a returned thinking block has changed, and that includes the tools. A change in an MCP server's tool list can fail the check, and Claude Opus 5.6 then answers by default with the "bound to a different conversation" 400 error, even though your code edited no messages.

The same logic applies to your migration work. Whenever a fix for Claude Opus 5.6 alters the system prompt or the tools, introduce it in new conversations and leave existing ones as they are.